Before launch, the lead on a travel planning assistant asks which parts of the product could break if Claude's answer gets halted midway. The thing to audit for is a streaming refusal: on Claude Platform, safety classifiers can stop a response while it streams. Four kinds of app behavior are affected.

The first is showing text to users as it arrives, like the assistant's live itinerary panel. The second is acting on partial output before the response ends, such as running a tool call early. The third is continuing a conversation after a stream stopped early. The fourth is following the events of a session in Managed Agents, which is in beta on the Claude API and Claude Platform on AWS. Each part of the travel assistant that does one of these needs to check for a refusal.